**Null or absent `purview_sensitivity_labels`**

`purview_sensitivity_labels`, the field on the Compliance API's `claude_project_document_uploaded` activity that reports the Microsoft Purview sensitivity labels of an uploaded document's file, is null or absent when no answer was recorded. One possible cause is that Anthropic had not enabled the field for the organization. Another is that the document was saved to the Claude project from text alone, without its file. Since more than one cause exists, an absent value does not show that the field was off.